`read:claude_tag` and `write:claude_tag` are the scopes that an Enterprise Admin API key needs for Claude Tag Bundle repositories: the first allows reading the repository lists and the second allows changing them. The key goes in the `ANTHROPIC_API_KEY` environment variable. You also need the Bundle's ID, which starts with `capp_`, and the general Claude Tag API prerequisites still apply. The Claude Tag API is a beta for Claude Enterprise organizations only.